**Finding the right object in Python and in the terminal**

Two people share infrastructure duties at a veterinary clinic scheduling company. One writes Python; the other prefers shell commands. Both want to stop clicking through the Claude Console to set up how their servers sign in to Claude.

The Admin API manages the three Workload Identity Federation (WIF) resources, and each has a Python SDK accessor and an `ant` CLI counterpart:

| Resource | Python SDK | `ant` CLI |
| --- | --- | --- |
| Service accounts (non-human identities) | `client.organization.service_accounts` | `ant organization:service-accounts` |
| Federation issuers (OIDC identity providers) | `client.organization.federation.issuers` | `ant organization:federation:issuers` |
| Federation rules (issuer-to-account bindings) | `client.organization.federation.rules` | `ant organization:federation:rules` |

Issuers and rules are nested under `federation`, while service accounts hang directly off `organization`. Either route needs an OAuth access token with the `org:admin` scope; an Admin API key is not accepted.